Hourly usage and estimated cost for each member, identified by name and email address, are readable by script in Claude for Government. The credential for this is an admin API key created in the organization admin portal with **Usage and cost reports** selected. What members type into Claude, their files, and their conversation content stay out of reach, because neither the Compliance API nor the Analytics API returns them.